**Amazon Bedrock and Google Cloud's Agent Platform compared in Claude Code 2.1.354**

Version 2.1.354 of Claude Code, the release that added Claude Opus 5.6 and Claude Sonnet 5.6, changed behavior on both of these cloud providers. One change below is shared, and the others apply to a single provider.

| Topic | Amazon Bedrock | Google Cloud's Agent Platform (Vertex) |
|---|---|---|
| Skills and commands with `model: opus`, `sonnet` or `haiku` | Use the session's version of that family | Use the session's version of that family |
| Provider-specific change covered here | Waiting and retries | Region choice and fast mode |

The shared rule for skills and commands also holds on Microsoft Foundry.

**Bedrock: longer waits.** Requests made with betas off, or after a failed stream, were changed to wait up to 15 minutes and to retry less. The new behavior does not apply when `CLAUDE_CODE_RETRY_WATCHDOG` is set. One variable undoes it:

```bash
CLAUDE_STREAM_IDLE_TIMEOUT_MS=300000
```

**Agent Platform: region.** Opus 5.6 and Sonnet 5.6 use whichever region was set for 5.5. If that region lacks the 5.6 models, 5.5 stays. Setting `VERTEX_REGION_CLAUDE_5_6_OPUS` or `VERTEX_REGION_CLAUDE_5_6_SONNET` is the exception to this rule.

**Agent Platform: fast mode.** Running `/fast` in the terminal was changed to switch to Opus 5.6 where that model can run fast. A separate change affects this entry when passed in `--settings`:

```json
"fastMode": true
```

Opus 5.5 ignored the entry on the Agent Platform. Since 2.1.354 it runs Opus 5.6 fast there at double the price, in the `global`, `us` and `eu` regions, and a `-p` run shows no notice of it.